**How do I kick off my Claude Code routine over HTTP? I keep getting 401.**

A cloud scheduled task in Claude Code (the feature formerly called routines, in research preview) starts through its API trigger when you POST to the task's `/fire` endpoint and put the task's bearer token in the `Authorization` header:

```text
POST https://api.anthropic.com/v1/claude_code/routines/<task ID>/fire
Authorization: Bearer <token>
```

If the request still holds example values such as `trig_01ABCDEFGHJKLMNOPQRSTUVW` or `sk-ant-oat01-xxxxx`, it fails with a `401` authentication error, because those are placeholders. Use the real **Fire URL** and the token that you copied when you added the API trigger to the task on the web. Each task has its own token, and that token triggers only that task.